**A teammate mapped `csae_report` to "content viewed" in our Access Transparency dashboard. Accurate?**

Change the label, because that code describes preservation. Access Transparency reports Anthropic's access to and preservation of your content through the Compliance API Activity Feed, and each event states a `reason_code`. The value `csae_report` means Anthropic preserved the content as evidence for a child safety (CSAE) report.

A suitable label would be "preserved as evidence for a child safety report." Group it with `policy_violation_investigation`, the other code defined in terms of preserved content. The codes defined in terms of viewed content are `safety_review` and `incident_response`.